**My logs show `reasoning_extraction`. Add more models?**

*On-call developer:* Some refused Claude API calls have the category `reasoning_extraction`. My plan is to append a third and fourth model to the fallback list. Good fix?

*Answer:* No. A refusal category is the label on a declined request, and `reasoning_extraction` is the one where a retry loop should stop instead of continuing down the list. A request refused under this category needs a different prompt, so the thing to change is the prompt. Have the loop exit as soon as it sees the category. With the Python SDK:

```python
details = response.stop_details
if details and details.category == "reasoning_extraction":
    break
```

For other refusals, the loop can keep sending the same request to the next Claude model until one doesn't refuse or the models run out.